**We run Workday, and a colleague told me Anthropic's HR plugin comes with a Workday connection already configured. True?**

That's mistaken. In the HR plugin (`human-resources`) of Anthropic's knowledge-work-plugins repository, the HRIS category has no included MCP server at all. Workday does appear, but as one of four listed options, alongside BambooHR, Rippling and Gusto. The plugin's files refer to this category with the placeholder `~~HRIS`, which means whichever HRIS the user connects. Workday can fill that role, as can any other HRIS with an MCP server, but the connection is not among the servers the plugin includes.